**A teammate told me one-hour prompt caching on Claude needs a special beta header. Which header do I send?**

You don't need one. The 1-hour cache duration for prompt caching has not required a beta header since August 13, 2025. Your teammate is probably remembering the period before that date, when the header was needed to use this duration. For new code that uses prompt caching with the 1-hour duration, leave the beta header out. Older examples that add a header just to enable 1-hour caching reflect a requirement that no longer applies.